Prompt caching prices on the Claude API are stated per million tokens. Claude Opus 5.6 and Opus 5.5 cost $4 for base input, $5 for 5-minute cache writes, $8 for 1-hour cache writes, $0.20 for cache hits and $20 for output. In the same order, Claude Sonnet 5.6 and Sonnet 5.5 cost $2, $2.50, $4, $0.10 and $10, and Claude Fable 5.2 costs $8, $10, $16, $0.20 and $40.